**Cumulative text versus the latest fragment in a live preview**

Code that renders a live preview of a Claude Managed Agents message usually wants everything received so far in one value. The Go SDK's beta accumulator keeps that running text, provided that the loop hands it all streamed events through `Accumulate` with no filtering by type. The stream itself is opened with `EventDeltas` listing `"agent.message"`. When an `event_delta` shows up, its `EventID` (a different field from `ID`) selects the text, and the method returning it is `AgentMessageText` on `anthropic.BetaManagedAgentsEventAccumulator`.

```go
soFar := acc.AgentMessageText(event.EventID)
```